A reviewer sometimes works through an evaluation of a Claude application, examining its test cases, harness and grading, and turns up no problems. The right report in that situation simply states that the eval looks fine. Inventing concerns so that the write-up has content is something the reviewer avoids. An eval audit has no required number of findings, and an audit ending with none counts as a legitimate outcome in its own right.